**I was browsing anthropics/oncall-kit and found INC-2041.md. That's a made-up incident, right, and not a real Anthropic outage?**

Yes, it is invented. The file sits under `test-fixtures/corpus/threads/` in Anthropic's oncall-kit GitHub repository, and its heading reads "INC-2041 — 2026-07-03 (FICTIONAL — test fixture)". Files in that folder are fictional incident threads written to look like a real incident channel. In INC-2041, an alerts-bot reports `deploy-error-rate` firing, and a responder named Priya Shah rules out a flaky canary and diffs the release against the previous one. The thread gives the root cause as an error spike after release that the canary missed because its sample was too small, records a rollback, and resolves at +29m once metrics return to baseline.